**Troubleshooting: a restricted plugin still loads in Slack**

*Applies to Claude Tag and the Claude Tag API, which is in beta for Claude Enterprise organizations. A Bundle is the Claude Tag object that gives Claude tools and plugins in Slack.*

**Symptom.** An admin set a plugin's installation settings to `not_available`, or limited it to a group of members, yet Claude's Slack sessions still load it.

**Cause.** A plugin that sits in a Bundle can go on loading despite those settings. It has to be taken out of every place where it was added.

**Fix.** Work through these in order:

1. Delete the plugin's ID from any list your pipeline sends. Otherwise the pipeline can add it back.
2. List your Bundles, read the plugins on each, and record which ones contain the ID.
3. Update each of those Bundles with a freshly read list that omits the ID.
4. Where the API refuses to change a Bundle, make the removal for that Bundle in claude.ai.
5. Open claude.ai and check the attachments that a Bundle listing can miss. These include all of Slack, a Slack workspace, and a Slack channel where an admin or a member added the plugin. Remove it there too.

**If it still appears.** A session that was already running when you removed the plugin might keep it.

**Before you start.** Be sure about the removal. A plugin limited to a group of members is one that the API can't add back afterward, and organizations with restricted changes might find they can't restore any removed plugin.